**How to set connector permissions on a custom role (Claude Enterprise)**

Connectors are the apps and services your organization has connected to Claude, such as Slack, Google Drive, or Jira. On Enterprise plans, a custom role's connector permissions decide which connectors, and which tools on them, the role can use. Capabilities are a separate matter: they cover Claude's built-in features.

1. Go to Organization settings > Roles and open the role.
2. Select the Connectors tab, which sits beside the Capabilities and Permissions tabs.
3. Decide the scope: all connectors, a single connector, or a single tool. To set a connector's tools one by one, set that connector to Custom.
4. Choose one of three levels:
   - **Always allow.** The tools are available, and members may set their own approval to "Always allow" to skip the confirmation on each call.
   - **Always ask.** The tools are available, but members confirm every call, and "Always allow" is removed from their personal approval menu for these tools.
   - **Blocked.** The connector or tool is hidden, so Claude can't see it or call it.
5. Save the role.

Check scheduled work before choosing Always ask. Scheduled tasks in the cloud may wait for approval or finish without those tools. Scheduled tasks on a member's computer behave the same way once Claude Desktop is up to date, with the exception of Claude Code routines.

Finally, confirm that the intended members have their role set to "Custom," because connector permissions apply to nobody else. Members with the User, Admin, or Owner role see every connector enabled for the organization, subject to the organization-wide tool policies per connector. Owners and Admins always see every connector so that they can configure it.